Not every conversation about Model Context Protocol (MCP) transports waits for a scheduled meeting. The Transports Working Group, which holds a weekly meeting, also handles topics asynchronously on Discord. A participant joins the MCP Discord through discord.gg/modelcontextprotocol and then looks for the group's channel, which is named `#transports-wg`.